**`"$schema"` in a Claude Desktop bootstrap response template**

`"$schema"` links a bootstrap response template to the published bootstrap JSON Schema, which gives you autocomplete and validation as you write. A bootstrap response is the JSON configuration that an organization's bootstrap server returns to Claude Desktop. In YAML, the comment `# yaml-language-server: $schema=…` does the same job. Replace the placeholder with the location of the schema you use, v1 for this flat format.

```json
{
  "$schema": "BOOTSTRAP_SCHEMA_URL",
  "inferenceProvider": "gateway"
}
```